About 170 reviewer agents were dispatched in the course of a single 10–12 hour security audit, as one unnamed customer tells it. At the end of the run, the customer received a write-up, fix pull requests and a policy proposal. The model that directed the audit was Claude Fable 5.2, and the account appears as a testimonial on Anthropic's solutions page for AI agents.